**Checking how a published directory connector is performing**

A connector author may want to know whether a server is healthy, how much it is used, which errors occur, and which Claude products and tools account for the traffic. After the MCP server is published in the Claude directory, the developer portal answers these questions with beta metrics: a health badge, headline numbers, an error breakdown, and per-product and per-tool usage. They appear on the server's Overview and Usage tabs.